`owner_type="organization"` narrows the Python SDK's plugin listing to a Claude Enterprise organization's own marketplaces, with results ordered newest first. The client reads an Enterprise Admin API key from `ANTHROPIC_API_KEY`, and a scope such as `read:plugins` authorizes this Plugins API call.

```python
client = anthropic.Anthropic()

plugins = client.organization.plugins.list(owner_type="organization", limit=20)

for plugin in plugins:
    print(f"{plugin.id}: {plugin.name}")
```

Iterating over `plugins` requests further pages automatically. The `limit=20` argument therefore fixes how many plugins arrive per page, and the loop can print more than 20 lines.